**I'm new to the Local Falcon plugin for Claude. Am I right that Falcon Guard protection can be paused and resumed, rather than only removed?**

Yes, pausing and resuming each have a tool of their own. The Local Falcon listing in the Claude marketplace includes four tools named for Falcon Guard and two for Guard reports:

```
addLocationsToFalconGuard
pauseFalconGuardProtection
resumeFalconGuardProtection
removeFalconGuardProtection
listLocalFalconGuardReports
getLocalFalconGuardReport
```

As the names indicate, `addLocationsToFalconGuard` adds locations to Falcon Guard, while `pauseFalconGuardProtection`, `resumeFalconGuardProtection` and `removeFalconGuardProtection` pause, resume and remove the protection. Guard reports are handled by a list tool, `listLocalFalconGuardReports`, and a get tool, `getLocalFalconGuardReport`. Note that the two report tools include "LocalFalcon" in their names, whereas the four action tools use "FalconGuard".